Automatic prompt caching is GA on Amazon Bedrock as a platform, with one exception that matters for Claude Fable 5.2 and Claude Mythos 5.2. It is requested with a `cache_control` field at the top level of the request, and the `bedrock-runtime` endpoint answers such a request with a 400 error. Since Bedrock serves those two models on `bedrock-runtime` alone, their requests have to mark explicit cache breakpoints instead.